Three Anthropic organizations hosted in the same AWS account need three buckets and three KMS keys. The account can be common to all of them, but a bucket cannot, because a bucket becomes tied to a single organization through use. Plan for this count when setting up the buckets that Claude workspaces write to under Enterprise Frontier Safeguards (EFS), Anthropic's beta offering that requires customer-owned storage.